After reviewing a quarter's referrals, a senior investigator at a regional payer wonders whether the finished run can teach the next one anything. She suspects that some patterns deserve their own automated check, and that her plan has particulars worth considering when findings are judged.

The fraud-detection skill in Anthropic's anthropics/healthcare repository ends with a step for this, called "Close the loop". It is step 8, the last one, and it is optional. The step points to a companion file:

```
${CLAUDE_PLUGIN_ROOT}/skills/fraud-detection/PROPOSE-DETECTORS.md
```

Following that file, the run is mined for two things. The first is new detector candidates; a detector is a deterministic script module that screens claims. The second is payer-specific adjudicate-time checks, meaning checks for the Adjudicate stage, where agents rule on findings that require judgment. The step comes after the referrals have been rendered and relayed.